A freelance event planner keeps two Slack workspaces, one for each of her biggest clients, and both are connected in Zapier. Some requests concern the first client and some the second, so neither workspace is obviously the one that should be the default. The build-connector skill in Anthropic's small-business plugin says not to fight over which account is the default.

Each Zapier connection has a `connection_id`, which `list_zapier_connections` can find. When an owner has multiple accounts for the same app, the skill passes the specific `connection_id` on each `execute_zapier_read_action` or `execute_zapier_write_action` call. A lookup for the planner's first client carries that workspace's ID, and a write for the second carries the other. The same approach covers someone with both a personal and a work Gmail.